Anthropic's Zero Trust for AI agents guide says that healthcare, finance, government and other regulated sectors face specific requirements, and that agentic AI deployments must address them too. In the guide's view, Zero Trust aligns with and enhances existing regulations. It also makes a forecast: the governing bodies that oversee these compliance regulations will likely adopt Zero Trust and integrate it into existing requirements.